A team lead is updating onboarding notes that tell new hires to type an install command, look over a details screen, and then reload before an add-on works. A new hire reports that no screen appeared and the add-on was already there.

The notes describe plugin installation from before Claude Code 2.1.339 (December 7, 2026). That release made two changes. First, typing this command was changed to install the plugin at user scope right away, instead of opening the details screen:

```
/plugin install <name>@<marketplace>
```

Second, open sessions were changed to load newly installed plugins on their own, instead of asking or waiting for `/reload-plugins`.

The lead can drop the reload step from the notes. Because the typed command installs immediately and at user scope, the notes should also warn people to check the plugin name and marketplace before they enter it.